Three to five published studies, taken from research done in Step 1, anchor a device protocol's account of how comparable devices have performed in patients. Registry data and post-market surveillance supply real-world evidence, and Claude summarizes efficacy, safety, adverse event rates and device complications before naming the evidence gaps the planned trial will fill. The clinical-trial-protocol skill in Anthropic's healthcare plugin places this under the heading Clinical Experience with Predicate/Similar Devices.